**I've got the ai-governance-legal plugin from claude-for-legal. How do I actually kick off an impact assessment? Is there a command?**

Yes. Invoke the `aia-generation` skill as a slash command, with an argument that either describes the use case or system or passes a triage result:

```
/ai-governance-legal:aia-generation "AI résumé screening for HR"
```

The skill is also meant to trigger on ordinary requests. Its listed phrases are "impact assessment for", "assess this AI use case", "run an AIA", "generate an AIA", "we need to document this AI system" and "AI risk assessment for X". It is likewise meant to be used after a use case triage returns a conditional result. AIA stands for AI impact assessment.